A developer building a wedding-planning assistant watches conversations run for weeks. She wants old messages shrunk into a summary while Claude's reasoning on the latest seating discussion stays usable.

Compaction with preserved thinking on Claude Platform covers this. In compaction, the API writes a summary block that replaces older messages. Models with preserved thinking check earlier thinking blocks against the conversation that produced them, and that check accepts an API-written summary. Thinking in the turns kept after the block can therefore stay valid, provided the feature's conditions hold.

The feature is in beta, works on select Claude models only, and is offered through the Messages API on every platform that supports it. She should build on the Messages API, send the `compact-2026-09-04` beta header, and confirm her platform lists her model. Claude Opus 5.5 is listed on all of them.